# Configuration review: controlling code execution in Chat on Claude Desktop 3P

An administrator of Claude Desktop on third-party (3P) wants Chat to read attachments without running code, and submits these changes. Advanced file analysis is the feature that lets Claude run code against files in a local sandbox VM.

| Setting | Proposed change |
| - | - |
| `chatAdvancedFileAnalysisEnabled` | `false` |
| `builtinToolPolicy` | `"Read"` set to `"ask"` |

**Comment 1: the flag alone doesn't achieve the goal.** On a device that can run Claude's virtual machine, Unified Claude, which is on by default in current versions, turns on advanced file analysis even where `chatAdvancedFileAnalysisEnabled` is `false`. To disable the feature, add `"Bash"` to `disabledBuiltinTools`; it works because analysis uses the same shell tool as a task's sandbox. That entry also stops Claude from running commands with its shell tool in tasks and Code sessions.

**Comment 2: the `"Read"` entry has a side effect.** If analysis stays on, a conversation that starts while `"Read"`, `"Grep"`, or `"Glob"` has a `builtinToolPolicy` value other than `"allow"` gets a sandbox that doesn't see project folders. An entry for one of those tools in `disabledBuiltinTools`, or a deny or ask rule in Claude Code's managed settings on the device, has the same result.

**Comment 3: host execution needs no setting.** Claude has no shell access on the host in Chat. With analysis on, code runs only in the sandbox. With it off, the VM never starts for Chat.

**Comment 4: if you keep analysis.** Devices need the sandbox VM bundle. The app downloads it from Anthropic unless you deployed the offline installer.